The tool use system prompt, which the Claude API adds automatically to requests with at least one tool, has a size set by two things: the model and `tool_choice`, the setting used to require a tool call. The values `auto` and `none` share one token count per model. The values `any` and `tool` share a second count, which is larger on every model that has both listed. Claude Opus 5, for example, uses 286 tokens in the first case and 406 in the second.